Of the six inputs to the CloudFormation template for an Enterprise Frontier Safeguards (EFS) S3 bucket, one is grouped as the deployer's own choice, `BucketName`. Three are grouped as values you are given: `OrganizationId`, `UserProfileId` and `RoleDigest`. The remaining two arrive already filled in, with "28" days for transcripts in `TranscriptsExpiryDays` and "2555" days for review files in `ReviewExpiryDays`. A different review-file lifetime goes on the deploy command line, in this form:

```
--parameter-overrides OrganizationId=... BucketName=... RoleDigest=... ReviewExpiryDays=<days>
```